A frontend developer at a logistics company has been asked to restyle an internal SAP application so that it carries the firm's colors. She works with a coding agent every day and would like it to handle SAP's theming questions as well, so she looks for an add-on built for that subject.

The Claude plugin marketplace lists one called UI Theme Designer, at claude.com/marketplace/plugins/ui-theme-designer. The listing describes it as a "General plugin for coding agents working with the UI theme designer SAP Help pages and the SAP Design System — including SAP Fiori design tokens." It suits her task because both of its subject areas concern theming: the SAP Help pages for the UI theme designer, and the SAP Design System with its Fiori design tokens. From the marketplace page she can install the plugin or follow the link to view its source.